A volunteer who maintains a Zoom tool for a neighborhood book club rearranged the startup code over the weekend. Now the very first thing the app asks of Zoom comes back refused, with a message that the app hasn't been set up yet.

The code she is seeing is `NOT_CONFIGURED`. In the Zoom Apps SDK, it means `config()` has not been called yet. The Zoom plugin's troubleshooting guide, in Anthropic's knowledge-work-plugins repository, states the rule plainly: call `config()` before any other SDK method. Its diagnostic workflow gives the same answer for a console error containing "not configured".

Her repair is a matter of order. The `config()` call moves back to the start, and the other SDK calls come after it:

```javascript
const config = await zoomSdk.config({...});
// other SDK methods follow
```